Teams running an Argo CD release older than 3.1 can't pin the Claude Enterprise MCP tunnel chart by digest. They copy the verified chart into a registry under their own control whose tags are immutable, and they specify the exact version. The extra step exists because those releases need a source with a `chart` field, and a version is all that such a source accepts.